**Claude for Desktop as a host for testing an MCP server**

Claude for Desktop is an existing Model Context Protocol (MCP) host that can be used to test a newly built MCP server. The latest version is installed from https://claude.ai/download, and a copy that is already installed should be updated to the latest version. The server is then added to the app's configuration file, `claude_desktop_config.json`. Two steps finish the setup: saving that file and restarting Claude for Desktop.